**Q: What's the smallest Python program that gets a reply from Claude Platform on AWS?**

Install the Python SDK with `pip install -U "anthropic[aws]"`, then use `AnthropicAWS`, the beta client for this platform:

```python
from anthropic import AnthropicAWS

client = AnthropicAWS()

message = client.messages.create(
    model="claude-opus-5-6",
    max_tokens=1024,
    messages=[{"role": "user", "content": "Hello!"}],
)
print(message)
```

The constructor takes no arguments here because it picks up `AWS_REGION` and `ANTHROPIC_AWS_WORKSPACE_ID` from the environment. For credentials, it uses the `ANTHROPIC_AWS_API_KEY` variable if set and otherwise falls back to the default AWS credential provider chain. The request goes to Claude Opus 5.6, so an organization with a Zero Data Retention arrangement should first confirm that the arrangement covers that model.